An undergraduate choosing a graduate lab notices that one professor has studied the same animal for years while changing questions and techniques, and she wonders whether that is a sound way to run a research program. The Parameter Fixation Strategy skill in Anthropic's bio-research plugin uses this pattern as its example of a well-constrained project.

In the example, a *Drosophila* neurobiologist fixes one parameter, the *Drosophila* nervous system, and leaves the specific questions and methods floating, meaning free to change. The skill gives two reasons it works: the scientist has deep expertise in the system, and many tools are available. The arrangement enables pursuing the most impactful questions as the field evolves. The skill describes fixing the system as a good choice for someone who is an expert in the organism, tissue or cell type.